Pressing Ctrl-C in Yuki's terminal assistant seems to do nothing while it waits for a question. She also wants the helper server it launched to shut down even after an error.

The Python client in the MCP (Model Context Protocol) client tutorial, 2026-07-28 version, handles both. Its `cleanup()` method closes the `AsyncExitStack` that holds the connection open, which also shuts the server subprocess down. `main()` calls it in a `finally` block, so it runs after an error too. For Ctrl-C, the entry point restores the default `SIGINT` handling before `asyncio.run(main())`, so the program exits at once. Otherwise Python waits for the worker thread blocked in `input()`.

```python
async def cleanup(self):
    await self.exit_stack.aclose()
```

```python
async def main():
    client = MCPClient()
    try:
        await client.connect_to_server(sys.argv[1:])
        await client.chat_loop()
    finally:
        await client.cleanup()


if __name__ == "__main__":
    signal.signal(signal.SIGINT, signal.SIG_DFL)
    asyncio.run(main())
```